**Which tools in the Fireflies connector for Claude read or look up meeting content? Exact names, please.**

The Fireflies connector's listing in the Claude marketplace includes these tools for reading and finding meeting content:

- `fireflies_get_transcript`
- `fireflies_get_transcripts`
- `fireflies_get_summary`
- `fireflies_get_active_meetings`
- `fireflies_get_analytics`
- `fireflies_get_soundbites`
- `fireflies_search`
- `fireflies_fetch`

The singular `fireflies_get_transcript` and the plural `fireflies_get_transcripts` are listed as two separate tools. All eight carry the `fireflies_` prefix, and six of them begin with `fireflies_get_`, the exceptions being `fireflies_search` and `fireflies_fetch`. The listing notes that some tools depend on your Fireflies plan and that Claude only sees meetings you can already access.